A freelancer has just finished editing the TypeScript files of an MCP server for a garden center and is ready to tell the client the job is done. He has only run it in the mode that reloads on each save.

One more step is required by the Node/TypeScript guide in the mcp-builder skill of Anthropic's anthropics/skills repository, which covers projects already on v1 of the TypeScript SDK. It says to always build the TypeScript code before running it, and it gives three commands:

```bash
# Build the project
npm run build

# Run the server
npm start

# Development with auto-reload
npm run dev
```

In the guide's `package.json`, `build` runs `tsc`, `start` runs `node dist/index.js`, and `dev` runs `tsx watch src/index.ts`. The implementation is not to be considered complete until `npm run build` completes successfully, so he runs that before reporting back.